`delete` and `archive` are the two removal methods in the Managed Agents SDK, and they are spread unevenly across resources. Environments, Sessions, Vaults, Credentials, and Memory Stores expose both. Session Resources, Files, Skills, and Memories expose `delete` alone. In Python and TypeScript, for example, `client.beta.vaults.delete` and `client.beta.vaults.archive` both exist, while a memory has only `client.beta.memory_stores.memories.delete`. Managed Agents is in beta; the Files and Skills APIs are out of beta.